The cold-start-interview skill in Anthropic's commercial-legal plugin makes an allowance for teams with poor contract visibility, such as scattered Drive folders and no CLM (contract lifecycle management system). Claude is told to accept whatever they can pull together, and the skill counts templates plus even 3-5 agreements as better than nothing. A condition is attached: every section of the practice profile, the document describing the team's positions, must be flagged with `[LIMITED DATA — N agreements reviewed]`.